A pull request review with no findings does not prove that the code is free of vulnerabilities, and published scan output is not guaranteed to be free of secrets. Masking is only a model's best effort, so a credential in the code may appear in the review, the job summary, an upload to code scanning or the report passed to a second job. Both warnings are Anthropic's, and they apply to the Claude Security GitHub Action.